**Worked example: a "Where is my order?" chat**

Suppose a customer writes to a Shopify store's live chat, asks where an order is, says that no tracking has arrived and gives no order number. The support agent uses the Shopify Customer Support by Chatway plugin from the Claude marketplace. Three of its skills bear on the case.

The agent can begin by asking for the customer's background. The `chatway-customer-context` skill exists for understanding a customer's history, earlier issues and past interactions in Chatway before a response goes out. It is the skill for checking whether this is a repeat issue, for account context, and for a handoff brief if a colleague is going to take over.

The topic of the message falls under `chatway-shopify-orders`, which handles Shopify order, shipping and refund questions in Chatway. "Where is my order?" conversations, missing tracking and a missing order number are all among its stated cases, and so are unfulfilled orders and partial shipments.

For the reply itself there is `chatway-ai-reply-assistant`. It draws on the conversation history and the user's Chatway knowledge base, and it can both draft and send. It is meant for answering live chat conversations or support tickets and for preparing reply drafts, so the agent can ask for a draft here.

Throughout the case, the plugin is working from Chatway conversations. It has no direct access to live orders, so it cannot look up this order's current state directly.